Because the supervising attorney at a law school clinic is the one on the hook for a missed deadline, warnings need to come early and late items need to stay visible. Anthropic's legal-clinic plugin (claude-for-legal repository) therefore sets default warnings at 14/7/3/1 days before the due date, which a clinic can configure. It keeps overdue entries flagged until explicitly resolved and carries the list to the incoming student through `/semester-handoff`. The skill built around these stakes is `/deadlines`.